Verifying a business, judging its financial and predictive risk, reaching a credit decision faster, watching the health of a portfolio and then acting on it are jobs for finance and credit teams. The Claude marketplace lists a product that claims to support all of them through AI assistants, agents and enterprise applications. That product is D&B Finance Analytics, which can be used only with a license for it.